**Q: Added the forward proxy to `networkPolicy.egress.mcpServers` on our running Helm stack and applied it. I assume the egress work for our Claude Enterprise MCP tunnel is finished?**

A: That was the first of two changes. The entry under `networkPolicy.egress.mcpServers` is temporary, and the pods still have their direct route to Anthropic. A second change removes that route: it points `networkPolicy.egress.anthropic` in `values.yaml` at the forward proxy and takes the proxy back out of `mcpServers`, and you then apply it to the stack.

Hold the second change until the tunnel client's `doctor` command shows that each pod uses the forward proxy. A tunnel client that lacks the proxy's address connects directly to Anthropic, and it loses its connection when the egress policy closes that route.